The dcf-model skill, part of the model-builder plugin in Anthropic's anthropics/financial-services GitHub repository, sets out four documentation practices for a discounted cash flow (DCF) valuation model. All assumptions should be documented, with the reasoning behind key inputs explained. Data sources should be cited so that each data point can be traced to where it came from. Any non-standard methodology should be described. Finally, uncertainties should be flagged by highlighting the areas where visibility is limited.